**So I opened a new repo, tried to add my favorite plugin with `/plugin install`, and Claude Code says it's "already installed globally". Do I need to force it somehow?**

No. Claude Code refuses with `Plugin '<name>@<marketplace>' is already installed globally` when the plugin is already installed at user scope or by managed settings. Either way it's available in every project, your new repo included, so nothing is left to add. The wording shifts slightly if you typed the bare name without `@<marketplace>`: the message then drops the word `globally`.

If you wanted to change the plugin's scope, turn it on or off, or configure it, type `/plugin` in the session and go to the **Installed** tab.